# "Hook could not read its input"

A tool call denied in Claude Code with the reason "Hook could not read its input" points to a hook script that was unable to read the JSON sent to it. Instead of staying silent, the script emitted `permissionDecision: "deny"` and exited with code 0. In PowerShell the check reads:

```powershell
$callInput = $null
try { $callInput = [Console]::In.ReadToEnd() | ConvertFrom-Json -ErrorAction Stop } catch {}
if ($null -eq $callInput) {
  '{"hookSpecificOutput": {"hookEventName": "PreToolUse", "permissionDecision": "deny", "permissionDecisionReason": "Hook could not read its input"}}'
  exit 0
}
```

The Bash counterpart also denies on unreadable input, though an absent command there turns into an empty string and draws no decision. Both are the example `block-rm` scripts for `PreToolUse`.